**`2/2`, `relay authenticated` and `at capacity`**

These three markers describe the connection health of a Claude Enterprise MCP tunnel on Kubernetes. `2/2` is the value that every gateway pod should have under `READY` in the output of `kubectl get pods`. `relay authenticated` lines should be present in the tunnel client's log, and they should list your route names. `at capacity` should not appear in that log at all. Output that differs from this calls for troubleshooting the tunnel.